**Turn on** is the button that restores claude.ai's Security posture page after it has been turned off. It is shown only to members who can turn the page off and on: an **Owner**, a **Primary owner**, or someone whose custom role has **Owner access**. The rest of the turned-off view is common to everyone who can see the page. No results are displayed, and the page reads **Security Center is off**.